A freelance consultant is building a Claude plugin for a client and wants to add a specialized helper with its own instructions. He is unsure what kind of file to create, where it belongs, and how settings are separated from instructions.

The `engineering-workflow` example plugin, from the create-cowork-plugin skill in Anthropic's knowledge-work-plugins repository, shows the pattern. An agent there is a Markdown file stored in the `agents/` folder. The frontmatter, which is the block between the `---` lines, holds five fields: `name`, `description`, `model`, `color` and `tools`. Everything after the frontmatter is the agent's instructions. A shortened version of `agents/ticket-analyzer.md`, with its example blocks and most of the body removed, looks like this:

```markdown
---
name: ticket-analyzer
description: Use this agent when the user needs to analyze tickets, triage incoming issues, or prioritize a backlog.
model: inherit
color: cyan
tools: ["Read", "Grep"]
---

You are a ticket analysis specialist. Analyze tickets for priority, effort, and dependencies.
```